"Of course the rule catches those bugs, you wrote it while looking at them," a colleague tells Hana, who leads a data pipeline team. She needs evidence that her review rule also works on mistakes she never studied.

The `/eval-builder` command in Claude Code (public beta, Claude subscription, v2.1.346 or later) provides that check. It runs `/code-review` on a test set of past pull requests. Once the set has 20 pull requests that introduced a bug, the eval keeps about a third of the set as a final check. Hana sees only total scores for that third, so its results tell her whether a rule in `REVIEW.md`, the file of review rules, works on bugs she didn't write it for. If her set has fewer than 20 such pull requests, she has Claude add more first.